Before shipping an agent whose tools come from a remote MCP server, a developer should find out whether replayed reasoning stays valid when that server's tools vary across requests. This holds for any Claude model with preserved thinking, where earlier `thinking` blocks depend on an unedited conversation. There are two ways to settle it: run a test of the integration, or hold the tool list fixed on setups that support doing so. The MCP connector documentation covers the second option under the heading "Pin an MCP server's tool list."